Two designers at the same agency compared notes about a failure. Both sat behind one proxy, and for both of them Claude could not read an artifact. Lena's Claude Code said `artifact content fetch failed (proxy refused the connection: HTTP 403)`, while Marco's showed only a generic network error with nothing about the proxy's refusal.

The Claude Code version can explain a gap like this. Before v2.1.238, when a proxy refused to open a tunnel to the artifact content host, `*.frame.claudeusercontent.com`, Claude Code reported it as a generic network error. From v2.1.238 on, the message says the proxy refused the connection and includes the proxy's HTTP status. If Marco runs an earlier version, his vague error may be the same refusal Lena sees, and her 403 indicates the fix: ask whoever runs the proxy to allow that host.